The Defense.com Threat Analysis plugin for Claude includes eight tools for querying threats in a connected Defense.com portal. They are `get_biggest_risks`, `get_new_threats`, `get_threat_to_remediate_first`, `search_threats_by_keyword`, `get_latest_detections`, `get_threats_by_assignee`, `get_threats_by_source` and `get_threat_details_with_context`. These eight are half of the sixteen tools on the plugin's Claude marketplace listing; the remainder are one workload tool and seven tools for training and awareness.